# Worked example: reading a List RBAC Roles response

An engineer at a Claude Enterprise organization, the only kind with access to the RBAC Roles API, calls `GET /v1/organizations/rbac_roles` on the Claude API (beta organization API) and receives status 200 with this body:

```json
{
  "data": [
    {
      "id": "rbac_role_016J8xVtKpDq3Wy9ZmN2hR4s",
      "created_at": "2024-10-30T23:58:27.427722Z",
      "display_name": "Project Editor",
      "source": {
        "type": "built_in"
      },
      "type": "rbac_role",
      "updated_at": "2024-10-30T23:58:27.427722Z"
    }
  ],
  "has_more": true,
  "next_page": "eyJjdXJzb3IiOiAicmJhY19yb2xlXzAxIn0"
}
```

The outer object has three fields. `data` is the array of BetaRBACRole objects, and here it holds a single role named "Project Editor". Its `source.type` is `built_in`, which tells the engineer that Anthropic provisioned it and that the organization's administrators cannot change or delete it.

Next comes `has_more`. This boolean is `true`, so the list continues beyond this page. The third field, `next_page`, supplies the opaque cursor for continuing; its type is string or null. To fetch the following page, the engineer passes that token unchanged as the `page` query parameter:

```bash
curl "https://api.anthropic.com/v1/organizations/rbac_roles?page=eyJjdXJzb3IiOiAicmJhY19yb2xlXzAxIn0" \
    -H 'anthropic-version: 2026-10-21' \
    -H "Authorization: Bearer $ANTHROPIC_API_KEY"
```

Had the call failed, the engineer would be reading a different path in the body. Apart from the general HTTP errors that any method can return, this endpoint has two specific codes, `organization_type_not_supported` and `parent_organization_required`. Each uses HTTP status 400 and is found at `error.details.error_code`.